Latency, cost and accuracy were the three metrics on which Claude stood out during one automotive company's comparison of major large language model providers, according to Anthropic's case study. The comparison took place in a sandbox environment that the company's team built itself, where providers were tested directly through their APIs. The company running that evaluation, as it began exploring generative AI, was Cox Automotive.